**Projects for quarterly engagement surveys**

A project in Claude Cowork can be created from a folder, and it suits teams that run an engagement survey each quarter. Create the project from the parent engagement folder, not from a single quarter's folder. Set up this way, prior survey cycles and your anonymization rules stay attached when a new quarter's analysis begins.